**Troubleshooting: null fields in per-user usage rows**

*Applies to:* the legacy Claude Enterprise endpoint `GET /v1/organizations/analytics/user_usage_report` (API key with the `read:analytics` scope). New integrations use `GET /v1/organizations/analytics/usage`.

*Symptom:* a dimension field in `data` is null.

*First check:* whether that dimension is in `group_by[]`. The fields `model`, `context_window`, `inference_geo`, `speed`, `product`, `rbac_group_id` and `slack_channel_id` stay null until the request groups by them. If the dimension is already grouped, the table gives the remaining causes.

| Field | Why a grouped row can still be null |
|---|---|
| `model` | The usage is not attributed to a specific model, such as code execution or some flat fees. |
| `context_window` (`0-200k` or `200k-1M`) | The row has no context-window pricing tier, as with code execution. |
| `inference_geo` (`global` or `us`) | The region is not set. The filter `inference_geos[]=not_available` matches these rows. |
| `product` | The usage cannot be attributed to a known surface. |
| `rbac_group_id` | This is the single unassigned row, for users in no group on that UTC day. |
| `slack_channel_id` | The usage came from outside Slack, is Claude Tag (Claude in Slack) usage with no channel recorded, or was recorded before channel attribution was enabled. |

Grouping by `speed` fills that field with `fast` or `standard`. A non-null `rbac_group_id` uses the tagged `rbac_group_...` spelling shared with the activity resources, so it can be passed back in `rbac_group_ids[]`.

*Related symptom:* `requests` looks wrong on a row with `product: null`. The field is normally the number of API requests in the row's scope, and it can itself be null. Sandbox or code-execution events surface with `product: null`, and for them `requests` counts execution spans rather than HTTP requests.